**Can a hook in the Python Agent SDK tell Claude Code to defer its execution? I tried returning `{"async": True}` from memory.**

Yes, but spell the key `async_`, with a trailing underscore. The return type for deferring hook execution in the Python Agent SDK is `AsyncHookJSONOutput`, a `TypedDict` with two fields:

```python
class AsyncHookJSONOutput(TypedDict):
    async_: Literal[True]  # Set to True to defer execution
    asyncTimeout: NotRequired[int]  # Timeout in milliseconds
```

Setting `async_` to `True` defers the hook's execution. `asyncTimeout` is optional and is counted in milliseconds, not seconds. You don't have to rename anything yourself: when the SDK sends the output to the Claude Code CLI, it turns `async_` into `async` automatically.